**"You already have a connector with this URL"**

"You already have a connector with this URL" and "Your organization already has a connector with this URL" are Claude messages meaning that the URL has already been added. They concern custom connectors, which link Claude to remote MCP (Model Context Protocol) servers. Look for the existing connector among your own connectors, or ask an Owner to check Organization settings > Connectors.